**Permission relay for a two-way Claude Code channel**

Permission relay lets a channel, an MCP server that pushes events into a Claude Code session, carry tool approval prompts to a remote user. Adding it to a two-way channel takes three parts:

1. `claude/channel/permission: {}` under `experimental` capabilities in the `Server` constructor.
2. A notification handler for `notifications/claude/channel/permission_request` that sends the prompt out through the platform API.
3. An inbound check that converts `yes <id>` or `no <id>` into a `notifications/claude/channel/permission` verdict.

Declare the capability only when the channel authenticates senders. Channels are in research preview, and Team and Enterprise organizations must explicitly enable them.